The simple custom tool streaming loop for Claude Managed Agents in Python reads `client.beta.sessions.events.stream(session.id)` and, for an `ask` call, waits for a person's approval, sends a `user.tool_confirmation`, and then executes the tool if the answer was yes. It does not account for an interrupt arriving in the meantime. If an interrupt closes the call before the tool starts, for example while someone is approving it, the tool still runs.